**Q: We run Claude Code in a self-hosted environment, and the pane from our mod never shows up. My laptop has a recent version, so what's missing?**

Check the version inside the self-hosted environment itself. To see what a mod draws there, that environment has to run Claude Code v2.1.326 or later. A mod is a plugin whose JavaScript or TypeScript handlers run inside Claude Code and can draw things such as a pane beside the transcript or a band above the prompt.

This requirement is higher than the general minimums for mods, which are v2.1.287 in the terminal and v2.1.286 in the Desktop app. An environment on, say, v2.1.300 is too old to show a mod's drawings, so update it to v2.1.326 or later.